**Getting cost per project tag across several child organizations**

A developer who wants spending per `cost_code` tag value for several child organizations has to query them one at a time. Project tags belong to individual organizations, so Claude Platform's Usage and Cost Analytics API (project tag reporting is beta, header `analytics-usage-cost-2026-08-24`) answers `400` when a cross-organization key tries to group or filter on them. That cross-organization key is the parent organization's key. The credential that works is the Analytics API key of each child organization, used on the usage endpoint or the cost endpoint:

```
group_by[]=tags.claude_project[cost_code]
```